**The remote server and the Claude Code engine in Claude Desktop SSH sessions**

The remote server and the Claude Code engine are the two programs that Claude Desktop places on a host, the machine at the other end of an SSH remote session. If Claude Desktop on third-party (3P) was installed with the offline installer, which serves networks that can't reach `downloads.claude.ai`, the installed package carries copies of both programs for Linux hosts. Copies for macOS and Windows hosts are not part of the package.